Staff at a ski-rental shop see the same "Something went wrong" banner whether the shop's network is down or Claude's API rejected the request. The .NET developer wants a distinct message for each case. Exception types in the Anthropic C# SDK draw exactly that line.

`AnthropicApiException` is thrown when the Claude API returns an error response. `AnthropicIOException` is thrown when the SDK can't connect to the API. Both extend `AnthropicException`, as do the SDK's other exceptions, so that base class works as the final catch. Below, `client` is an `AnthropicClient` and `parameters` is a `MessageCreateParams`:

```csharp
try
{
    var message = await client.Messages.Create(parameters);
}
catch (AnthropicApiException)
{
    Console.WriteLine("The API returned an error.");
}
catch (AnthropicIOException)
{
    Console.WriteLine("Could not connect to the API.");
}
catch (AnthropicException)
{
    Console.WriteLine("Another SDK error occurred.");
}
```